Two supports that cover the same cognitive ground do not both belong on a below-level science task, so the redundant one is removed. The approach is to choose the main scaffold before anything else, then allow another only when it brings a genuinely different mode of support. Claude follows this ordering under the scaffold density cap, the limit of 1–2 embedded scaffolds per task set in the science reference of Anthropic's `k12-lesson-differentiation` skill.